**Q: I noticed `dangerouslyDisableSandbox: True` in a Bash tool input while running the Python Agent SDK with the sandbox enabled. What is that, and should I worry?**

It's a request from the model to run that command outside the sandbox. The model can make such a request when the sandbox option `allowUnsandboxedCommands` is enabled, and that option defaults to `True`. Claude Code then evaluates permissions for the request.

Take it seriously, because a command running with `dangerouslyDisableSandbox: True` has full system access. Your `can_use_tool` handler, the permission callback passed in `ClaudeAgentOptions`, must validate these requests carefully before allowing them. Some requests skip the handler altogether, for instance when an allow rule like `Bash(curl *)` approves the command, so your allow rules need review as well.